An old handover document for a gardening advice chatbot says only that "Anthropic doesn't keep our prompts" and labels the arrangement Legacy ZDR. The developer who inherited the bot wants to know whether this is the same as Enterprise Frontier Safeguards (EFS), the beta offering he has read about for Claude Platform.

Both are forms of Zero Data Retention (ZDR), but they work differently. Legacy ZDR has real-time safeguards and no automated safety monitoring, meaning no automated systems looking for misuse patterns across many requests. Under Legacy ZDR, Anthropic doesn't store prompts or responses after the API response is returned, except where needed to comply with law or combat misuse. The handover note omits that exception and should be corrected. EFS does include automated safety monitoring, which analyzes encrypted data written to storage that the customer owns.